**Q: If a portfolio trailed one index but beat another, I figure the client-report skill in anthropics/financial-services lets me show the flattering comparison. Right?**

No, the skill rules that out. Anthropic's client-report skill, which is part of the meeting-prep-agent plugin, says: "Benchmark selection matters — use the benchmark from the IPS, not whatever looks best". IPS stands for investment policy statement. Claude is thus instructed to take the comparison from that document rather than pick the index that makes results appear strongest. The benchmark is set among the report parameters in the first step, and it then appears in the household performance table, the by-account table and the allocation table.